**`/claude-api cost-optimize` and Admin API coverage**

`/claude-api cost-optimize` is a command added in Claude Code 2.1.247. It profiles an existing project's Claude API spend and works through cost levers one measured change at a time. The levers are caching, token hygiene, batch, effort and model choice.

```
/claude-api cost-optimize
```

That release also updated the `/claude-api` skill with Admin API coverage: organization members, invites, workspaces, API keys, rate limit reports, workload identity federation and CMEK.